While looking through a test laptop, a desktop engineer named Priya noticed small credential files appearing in an AI app's data folder and disappearing later. She started drafting a nightly script to delete them and tighten their permissions.

The app is Claude Desktop on third-party (3P), and the script isn't needed. These are transient credential files. Some processes cannot receive credentials through an in-memory channel, so Claude Desktop on 3P writes short-lived files that those processes read instead. All of these files are created with owner-only permissions, and the app cleans them up automatically.

Priya will find them at two paths within the application-data directory: `ccd-session-secrets/<session-id>/` for a session's AWS credentials files, and `cli-probe/` for the same kind of files used by **Test connection** in the in-app configuration window.